"Our repository is a mix of everything," said the maintainer of a small open-source library, looking at a folder that held `.tsx` components, a `.cjs` config file and several `.mjs` scripts. She wondered whether a code intelligence plugin for Claude Code would understand only the plain `.ts` files and skip the rest. The TypeScript LSP plugin, a TypeScript/JavaScript language server for Claude Code, supports all major TypeScript and JavaScript file types. On the TypeScript side, these include `.ts`, `.tsx`, `.mts` and `.cts`. On the JavaScript side, they include `.js`, `.jsx`, `.mjs` and `.cjs`. Her components, her config file and her scripts all use extensions from that list, so the plugin covers each of them.